The MCP connector, a beta Claude Platform feature for calling remote Model Context Protocol (MCP) servers from the Messages API, is not eligible for zero data retention, abbreviated ZDR. Data from the feature is retained according to the standard policy. Its ZDR eligibility is therefore "not eligible", and the standard policy is the one that describes what happens to the data.